A legal technologist evaluating review tools has one main worry. A tool that sees only retrieved snippets might miss the clause on page 40 that overrides the one on page 3, and she asks how much of each contract gets read.

The fan-out step of the tabular-review skill, in the corporate-legal plugin of Anthropic's claude-for-legal repository, runs one sub-agent per document, in parallel. Each sub-agent is told to read the entire document, "not a RAG chunk — the whole thing," a RAG chunk being a retrieved excerpt. It then finds the relevant provision for each column and returns a structured row with four fields per column:

```
{value, state, quote, location}
```

These hold the typed answer, its status, the verbatim supporting text and where that text lives in the document.